Turning a team's tribal knowledge into "something Claude just knows" is the job Anthropic assigns to skills in its advanced Claude Code training. Alongside skills, the training teaches Plan Mode as the tool for high-stakes changes and shows "CLAUDE.md done right," with memory that can be nested directory by directory. In the "Claude Code: Advanced" workshop, these three subjects are grouped under the heading "Context that compounds."